A university librarian is updating a guide to research tools for the computer science department. Faculty always ask her the same thing about a new entry: how much does it actually cover?

For Lacuna Research, a literature search connector on the Claude marketplace, the marketplace listing supplies four figures. It claims over 2.3 million papers and preprints, 215,000 authors, 6,200 venues and 28,000 research directions. The listing gives the subject range as deep learning, computer science and AI.

In her guide she attributes those numbers to the listing, because that is where the claim is made. She also notes that the paper count includes preprints and is stated as "over 2.3 million", which makes it a lower bound. Authors, venues and research directions are searchable alongside the papers themselves.